**`server.registerTool()` in the MCP TypeScript SDK**

`registerTool` adds a tool to an `McpServer`, the object that speaks MCP in the MCP TypeScript SDK (usable from JavaScript). It takes three arguments: the tool's name, an object holding `title`, `description` and `inputSchema`, and a handler function that runs when Claude calls the tool. Anthropic's MCP server quickstart registers `roll_dice` in this shape, with the bodies shortened here:

```js
server.registerTool(
  'roll_dice',
  { title: 'Roll dice', description: '...', inputSchema: {...} },
  async ({ sides, count }) => {...},
);
```